**How to tell whether the proxy setup or the artifact host is the problem in Claude Code**

*Question:* Claude Code keeps reporting "proxy refused the connection" when Claude reads artifacts. How can I tell whether my whole proxy configuration is broken or only that one destination is refused?

*Answer:* Check the address and credentials in your proxy variable (`HTTPS_PROXY` or a related one) first. Then run this probe from the shell you start Claude Code in, substituting your own proxy URL:

```bash
curl -x http://proxy.example.com:8080 -I https://api.anthropic.com
```

On Windows PowerShell, run `curl.exe` in place of `curl`. If the probe fails the same way, fix the proxy setup before anything else. If it succeeds, the refusal is specific to the artifact host, `*.frame.claudeusercontent.com`.